Setting a tracer provider and a content mode on the same Anthropic TypeScript client means writing them at different depths. The provider goes in the top level of the OpenTelemetry configuration object. The content mode, `"content"` in this example, needs one more pair of braces around it. That inner object is named `traces`, its key is `contentMode`, and the top-level key for the provider is `tracerProvider`.

```typescript
new Anthropic({ openTelemetry: { tracerProvider: provider, traces: { contentMode: "content" } } });
```

The variable `provider` is an OpenTelemetry tracer provider built beforehand.